The developer of a crop-forecasting app has a ticket that has been open for days: "get a key so the nightly job can read our Claude event history." The company's organization is Claude Models on Google Cloud (Anthropic managed).

The ticket asks for something this kind of organization never makes. The event history is the Activity Feed of the Compliance API (`GET /v1/compliance/activities`), and Claude Models on Google Cloud (Anthropic managed) organizations don't create Compliance Access Keys or Admin API keys for it.

To read the Activity Feed, or to call the Safety Cases API, the nightly job uses the platform's credentials and the platform's base URL without the workspace. The pattern of sending a key in `x-api-key` to `https://api.anthropic.com` belongs to organizations that hold those keys. The `anthropic-version` header, for example `2026-10-21`, still goes on every request.